An AI governance counsel at a company operating in the European Union is about to have a first AI usage policy drafted, and she wants to know which European material it will be adapted from. The policy-starter skill, part of the ai-governance-legal plugin in Anthropic's claude-for-legal repository, picks model policy sources according to the regulatory footprint recorded in the team's practice profile, the file that describes the team to the plugin.

For the EU, the skill lists the EU AI Act compliance framework, naming Article 4 on AI literacy and Article 17 on quality management. It also lists national DPA AI guidance (CNIL, DSB, Garante, AEPD), EDPB guidelines, and the AI policies of EU institutions. Claude is instructed to search the web for the most recent published guidance, cite what it uses, and adapt it into a draft for attorney review.